# Decision guide: finding out who did something in the Claude Compliance API feed

The way to trace an actor in `GET /v1/compliance/activities` depends on what kind of actor you are looking for.

**You know the user.** Filter on the server with `actor_ids[]`. Get the `user_...` ID from `GET /v1/compliance/organizations/{org_uuid}/users`. If your code already says `user_ids[]` for other compliance routes, that alias works too, and values sent under both names are merged. For example, to see whether one administrator invited anyone by email to a role in the organization's verification program, combine their ID with the activity type `verification_program_role_invite_sent`.

**The actor is not a user.** `actor_ids[]` currently supports only `user_...` IDs, so fetch the records and inspect the `actor` object found on records such as `abuse_decision_received`. Its `type` tells you which field to match:

| Looking for | `actor.type` | Field |
|---|---|---|
| An API key | `api_actor` | `api_key_id` |
| An admin API key | `admin_api_key_actor` | `admin_api_key_id` |
| A service account | `service_account_actor` | `service_account_id` |
| An unauthenticated user | `unauthenticated_user_actor` | `unauthenticated_email_address` (optional) |
| An agent under its own identity | `agent_actor` | `agent_id`, such as "cagt_01HX..." |
| SCIM directory sync | `scim_directory_sync_actor` | `directory_id`, `workos_event_id`, optional `idp_connection_type` |

**You have an IP address.** The first four rows, together with `user_actor` (which also has `user_id` and `email_address`), include `ip_address` and `user_agent`.

**No customer seems involved.** A `system_actor` marks automated background work by Anthropic systems with no user or customer credential, and `service` names the process when known. An `anthropic_actor` offers an optional `email_address`.